Lena supervises a car rental support agent and has just read the results of turning its damage-report specialist into a tool. She asks what exactly she has to answer and where her choice gets recorded.

In Anthropic's single-agent-loop-kit, the check-in at the end of step 4 of the skill ("Keep a subagent, called as a tool") has a Need part containing one question:

```
Keep it and go on to <next item>? keep and go on / keep and stop / fix / revert
```

The placeholder `<next item>` stands for the next item on the worklist. Lena picks one of the four answers, since the skill has Claude recommend and the person decide. After that, the item is ticked in `PLAN.md` with the numbers and her decision.